Claude 3.5 Sonnet offered intelligence similar to Claude 3 Opus while being 2x faster, according to Anthropic's customer story about Perplexity, the conversational answer engine. Anthropic said this performance boost, combined with cost-effective pricing, made Claude 3.5 Sonnet ideal for complex, context-sensitive tasks. Perplexity offered the model to paid users as one of two choices, the other being Claude 3 Opus.